The session tool runner is the part of an Anthropic SDK that runs tools for a Managed Agents session. With OpenTelemetry SDK tracing set up, the Python, TypeScript, and Go SDKs trace each tool that this runner executes, in addition to tracing the requests your code sends. Those three languages are the ones named for tool runner tracing in Managed Agents. The feature applies on the Claude API, Claude Platform on AWS, and Claude Models on Google Cloud (Anthropic managed).